A corporate launcher rollout for Claude Code can have no effect on machines running an old release. Before v2.1.208, Claude Code disregards the launcher environment variable, so all of its processes start without the launcher. Before v2.1.210, it skips the launcher settings key as unrecognized and raises no error about it. For this reason a deployment should be followed by a check, with `/status` in a session or `claude daemon status` in the shell, that the launcher is in use. The v2.1.208 minimum belongs to `CLAUDE_CODE_PROCESS_WRAPPER`, and the v2.1.210 minimum to `processWrapper`.